Ingrid manages budgets for a consultancy's engineers and wants to spot which members currently enjoy an automatically approved increase to their cap. Most rows in her report show nothing in that field.

That is expected. In `anthropic_effective_spend_limits`, a data source of the Anthropic Terraform provider (public beta), `items.auto_raise` mirrors the `auto_raise` of the limit that `spend_limit_id` identifies. It is `null` unless two conditions both hold: the row's `source` is the member's own per-user limit (type `user`), and that limit has an automatic raise. A limit coming from a workspace, a seat tier or any other source type shows `null`.

```hcl
data "anthropic_effective_spend_limits" "all" {}

output "raised" {
  value = [for row in data.anthropic_effective_spend_limits.all.items :
    row.spend_limit_id if row.auto_raise != null
  ]
}
```